# Common slips when installing the Anthropic SDK for OpenTelemetry: Ruby, Rust, Python and C#

Tracing Claude calls with OpenTelemetry starts from the latest Anthropic SDK. These four slips happen at the install step.

**Ruby: picking the wrong Bundler command.** The choice depends on the `Gemfile`. With no `anthropic` entry there, run `bundle add anthropic`; with an existing entry, run `bundle update anthropic`. Follow with `bundle add opentelemetry-sdk` if the app has never used the OpenTelemetry SDK.

**Rust: omitting the feature or mixing versions.** For tracing, the crate is added with a Cargo feature whose name carries an OpenTelemetry version, and the OpenTelemetry crates have to match that version. `opentelemetry-0_33` means 0.33 for all three crates:

```bash
cargo add anthropic --features opentelemetry-0_33
# Only if the app doesn't use the OpenTelemetry SDK yet:
cargo add opentelemetry@0.33 opentelemetry_sdk@0.33 opentelemetry-stdout@0.33
```

The crate names also differ in punctuation: `opentelemetry_sdk` has an underscore and `opentelemetry-stdout` has a hyphen.

**Python: dropping the upgrade flag.** The command is `pip install --upgrade anthropic`, which covers both a fresh install and an upgrade. An app new to OpenTelemetry then runs `pip install opentelemetry-sdk`.

**C#: guessing the OpenTelemetry package name from another language.** The SDK arrives with `dotnet add package Anthropic`. The companion command for an app without the OpenTelemetry SDK names the console exporter, the component that prints spans (records of traced operations):

```bash
dotnet add package Anthropic
dotnet add package OpenTelemetry.Exporter.Console
```

In each of the four languages, the OpenTelemetry command is skipped when the application already uses the OpenTelemetry SDK.